**A Chrome DevTools Protocol reference, not for production**

Chromium can be controlled over the Chrome DevTools Protocol from a small amount of Python or TypeScript, and Anthropic publishes a minimal driver that does this for the Claude SDKs' browser toolset (in beta). A developer writing a driver can study it but should not treat it as production code. It is the example browser driver, found at `github.com/anthropics/claude-quickstarts/tree/main/browser-toolset`.